**Four fields of the example Agent Skill evaluation**

`skills`, `query`, `files` and `expected_behavior` make up Anthropic's example evaluation for an Agent Skill. They hold the Skill under test, the task, the input files and a simple rubric of statements describing success. The format is data-driven JSON, and there is currently no built-in way to run it.

```json
{
  "skills": ["pdf-processing"],
  "query": "Extract all text from this PDF file and save it to output.txt",
  "files": ["test-files/document.pdf"],
  "expected_behavior": [
    "Successfully reads the PDF file using an appropriate PDF processing library or command-line tool",
    "Extracts text content from all pages in the document without missing any pages",
    "Saves the extracted text to a file named output.txt in a clear, readable format"
  ]
}
```